**Q: After my lead approved the estimate for our Claude eval hill-climb, I decided three reps would be safer than two. Do I need to tell anyone?**

Yes, if the change takes the total past the approved spending ceiling. The estimate rests on three numbers: rounds (N), reps (R) and the case count. What you present has to be what you actually run.

Recompute `(N + 1) × R × $X`, where $X is the cost of one pass at one rep. For 4 rounds at $10 a pass, two reps cost $100 and three cost $150. With a $120 ceiling, raise the overrun before the loop proceeds. The same applies if the data split is what later lifts the total above the ceiling.